A museum's finance officer is approving an audio-guide script generator and asks for the worst monthly bill the Claude API could produce, both now and if the project grows. The developer had planned to estimate it from visitor numbers.

A firmer figure exists in the monthly spend cap, the most an organization can spend on the Claude API in a calendar month. It depends on the organization's usage tier:

| Usage tier | Monthly spend cap |
| --- | --- |
| Start | $500 USD |
| Build | $1,000 USD |
| Scale | $200,000 USD |

On Start the museum's ceiling is $500 USD, and on Build it is $1,000 USD. The Custom tier has no monthly cap; those limits are arranged with an account team. Reaching a cap pauses API usage until 00:00 UTC on the first day of the next month, unless a higher limit is requested sooner. The current cap appears at `platform.claude.com/spending/spend-limits`.